The Windows/C++ `UsageTracker` in the partner-built Zoom plugin's "Minutes Calculation for Billing" guide inherits from `IZoomVideoSDKDelegate` and overrides three Video SDK callbacks: `onSessionJoin()`, `onUserJoin` and `onUserLeave`. The two user callbacks each receive an `IZoomVideoSDKUserHelper*` and an `IVideoSDKVector<IZoomVideoSDKUser*>*`. The vector is walked with `GetCount()` and `GetItem(i)`, and user details are read with `getUserName()` and `getUserID()`.

```cpp
void onUserJoin(IZoomVideoSDKUserHelper* helper,
                IVideoSDKVector<IZoomVideoSDKUser*>* users) override {
    for (int i = 0; i < users->GetCount(); i++) {
        auto user = users->GetItem(i);
        ParticipantUsage usage;
        usage.name = user->getUserName();
        usage.joinTime = std::chrono::system_clock::now();
        participants[user->getUserID()] = usage;
    }
}
```